"Streamable HTTP recommended for new MCP servers" is a draft announcement kept at `drafts/announcement-sse-deprecation.md` in the GitHub repository anthropics/claude-ai-mcp, the communication hub for MCP (Model Context Protocol) integration in Claude.ai. Its type is listed as Deprecation, and its status reads "Draft - needs comms review". The summary of the draft recommends that all new MCP servers use the Streamable HTTP transport instead of SSE, which stands for Server-Sent Events.